**Decision guide: where to install the Instrument Data to Allotrope skill**

The `instrument-data-to-allotrope` skill standardizes raw laboratory instrument files with Claude. It comes as a ZIP download and works in both Claude.ai and Claude Code. Your role and the product that you use determine the route.

| Your situation | Route |
|---|---|
| Organization Owner on a Team or Enterprise plan | Upload for the organization in Claude.ai |
| Individual Claude.ai user | Upload the ZIP yourself |
| Working in Claude Code | Unzip into the skills folder on your computer |

**Choose the organization upload if you own a Team or Enterprise organization.** After confirming in Organization settings that skills and code execution are both on, go to the organization's skills and plugins. The add button at the top is where you upload the ZIP file.

**Choose the individual upload if you are adding the skill yourself in Claude.ai.** Download the ZIP and open skills in Claude. Select Add, pick the upload option, and then select the ZIP file. Should skills or the Add option be absent, search for "Code execution" in Settings and make sure that it is enabled. Members of a Team or Enterprise plan who hit this problem should contact their team admin.

**Choose Claude Code if that is where you work.** This route differs from the other two because nothing is uploaded. You unzip the download into a new `instrument-data-to-allotrope` folder inside `~/.claude/skills/` on your own machine.